Gabriel traces every Claude call in his .NET travel-booking service. When Claude declines a request, his own wrapper code copies the kind of refusal onto the trace so that his dashboards can group by it.

The client covers this itself. Anthropic C# SDK 13.21.0 (2026-12-14) added the refusal category to the client's OpenTelemetry spans, the records of individual operations that make up a trace. After upgrading to that version or later, Gabriel can look for the category on the client's spans and reconsider his wrapper.

His team also works with Amazon Bedrock and has code that branches on what kind of caller is involved. Version 13.22.0 (2026-12-16) added two caller types for Amazon Bedrock, IAM user and root user. Moving to 13.22.0 gives him both changes, and that branching code gains two cases to handle.